A sole in-house lawyer at a manufacturer once received a contract review that marked everything urgent, advised her to "consider revising" several clauses and named no one to sign off. She couldn't act on it.

The vendor-agreement-review skill, part of the commercial-legal plugin in Anthropic's claude-for-legal repository, tells Claude to check for those three faults before delivering a review. Its pre-delivery quality checklist includes these items:

```
- [ ] Every issue has specific replacement language
- [ ] Risk levels are calibrated (not everything is Critical)
- [ ] Approver is named, not "escalate to legal"
```

Each flagged term must therefore come with actual wording to propose. Severity ratings, which run from Critical to Low, must reflect the real risk of each issue. The approver must be identified by name. The skill's stated aim is a review memo that the lawyer can act on in one pass.